Claude Fable 5.2 belongs at the second step of model selection on the Claude API, not the first. Most workloads should begin on the latest Claude Opus model. Run your evals there and try higher effort, the setting that controls thinking depth. Claude Fable 5.2 becomes the right move when those evals, run on a Claude Opus model at higher effort, still don't meet your requirements.